**Anatomy of a multi-agent system: the Cookbook's AI Chief of Staff**

On September 12, 2025, the Claude Cookbook published a Python notebook that builds an AI Chief of Staff for a 50-person startup that has just raised a $10M Series A. The notebook calls its toolkit the "Claude Code SDK" and imports it as `claude_agent_sdk`. It assembles the agent from seven SDK features, beginning with the simplest:

- the Bash tool, for executing scripts
- CLAUDE.md files, which act as persistent memory and instructions
- custom output styles
- plan mode
- slash commands
- hooks
- subagents

Each feature carries a particular responsibility in the finished system. Subagents, which are agents with their own instructions, tools and context, take on specialized tasks; the `financial-analyst` subagent receives the financial analysis. Hooks serve as compliance guardrails and keep audit trails, such as the log of report edits in `chief_of_staff_agent/audit/report_history.json`. Slash commands exist for user convenience: `/budget-impact` is a short name for a full prompt.

Output styles control how the agent speaks to different stakeholders. They are stored in `chief_of_staff_agent/.claude/output-styles`, and the closing demo chooses one by name when it calls the notebook's wrapper function, `send_query()`, with `output_style="executive"`.

Connecting the agent to outside systems is a separate step, left to the following notebook on the observability agent. That step uses Model Context Protocol (MCP) servers, which link an SDK-built agent to external services, custom integrations and external data sources, and so extend what it can do beyond the built-in tools.